A product manager debating where a language model belongs in her company's software wonders whether it should be a chat window added at the end or something deeper. Mark Richards, CEO of Presien, described his company's choice directly. Presien, which runs computer vision models on construction and mining machinery, adopted Claude "not as a chatbot layer sitting on top of our data, but as the reasoning engine at the heart of our intelligence platform." That platform is /loop. In it, Claude pulls detection events, cross-references them against company documentation and determines what action is needed. Richards made the remark in Anthropic's case study, tying the decision to earlier safety workflows that were manual and reactive.